**From levels above** is the part of an organization's **Plugins** card in Claude for Government that shows the plugins added by the tenant. Plugins can be added at two levels, tenant or organization, and those added at the tenant level flow to every organization. If an organization adds a plugin with the same name as one of the tenant's, the organization's plugin takes priority for that organization's members.